**`effort` with thinking on or off**

The `effort` parameter in the Claude API has no prerequisite that thinking be active. It applies to every output token: text, tool calls and function arguments, plus thinking whenever thinking happens. A response containing no thinking is therefore still shaped by the chosen level. On Claude Sonnet 5.5, for example, `thinking: {"type": "between_tools"}` makes the model respond without thinking first and can be combined with `low`, `medium` or `high` effort, though `xhigh` and `max` return a 400 error in that mode.